**`auto` and `always_ask`: conditions for each on a new custom tool**

`auto` and `always_ask` are the two recommended `permission_policy` choices for a new custom tool in Claude Managed Agents. `auto` fits when the client serving the tool checks `evaluated_permission` and runs only allowed or approved calls. `always_ask` fits when a person must approve, when the tool's effects can't be undone, or when relayed end-user text alone should not make it run. The advice covers new tools; leave an existing tool's policy as it is unless the user asks for a change.